**Q: So my session has several tabs open, and I noticed some browser tool calls from the Claude Messages API don't say which tab they mean. Where does the typing end up in that case?**

It goes to the active tab. In the browser toolset, the `type` and `wait` actions accept an optional `tab_id`, a string (or null) that names the tab to act on, and both default to the active tab when it is omitted. This `type` input has no `tab_id`, so it applies to whichever tab is active:

```json
{"text": "hello"}
```

Adding a `tab_id` directs the action to that specific tab instead. The `scroll` and `javascript_exec` actions also accept an optional `tab_id` in their inputs.